To tell whether a server tool call has run in a Claude Messages API response whose stop reason is `tool_use`, match IDs. A finished call has a result block, `web_search_tool_result` for web search, whose `tool_use_id` equals the call's `id`, for example `srvtoolu_01HxbWnMRmbWyMfUtJKC45rA`. A call lacking that partner is still waiting, and the absence is the only evidence in the response. The block types to examine are `server_tool_use` and `mcp_tool_use`.